**I assumed Zapier had to wire Claude Cowork to Slack, Jira and Drive through a separate connector for each. Is that how they did it?**

Not according to Joe Stych, Zapier's Head of Product Marketing. In Anthropic's Claude Cowork customer Q&A, he said the team primarily used the Zapier MCP server, which exposes Zapier's tools to an AI client. Zapier already connects to services like Slack, Glean, Drive and Jira, among thousands of other tools integrated into it. Stych's point was that "the Zapier MCP gives us one tool that lets us pass through to other services." That single server acted as the route from Cowork to those apps. His word was "primarily," so he did not claim it was the only connection Zapier used.